Comparing what successful simulated trials observe with the true effect yields one number: observed-conditional-on-success minus the true median. The Clinical Trial Forecast skill's `sim_finalize` prompt, in the anthropics/life-sciences repository, calls this the winner's-curse gap. A separate range, the central 50% of the observed effect taken over all simulations, is named the most likely observed outcome band. The figure that draws the true-effect distribution (all iterations) together with the success-conditional observed effect, marking the distance between their medians, is `winners_curse.png`.